**`/simplify` in Claude Code 2.1.154 still hunts for bugs like `/code-review --fix`, doesn't it?**

Not as of that version. Claude Code 2.1.154 changed `/simplify` so that it runs a cleanup-only review and then applies the fixes it finds. The review covers four areas: reuse, simplification, efficiency and altitude. Before the change, `/simplify` ran the full `/code-review --fix` review, which is the bug-hunting one; version 2.1.152 had wired `/simplify` to invoke that command. From 2.1.154 the two commands did different jobs, with `/simplify` limited to cleanup and `/code-review --fix` remaining the full review.